**Which client method does auto-resume cover?**

*I've set up the SDK's auto-resume helper for Resumable Messages. Which call path do my requests need to use, and does it differ by language?*

Send them through the beta messages interface. Its spelling varies across the Anthropic SDKs:

- `client.beta.messages` as the general form, as in Python
- `client.Beta.Messages` in C# and Go
- `client.beta().messages()` in Java and Rust
- `$client->beta->messages` in PHP

For requests on that interface, the SDK turns on Resumable Messages and sends the `resumption-2026-10-08` beta header itself, so you don't add either by hand. It also gathers the output of all the requests in the turn into one response. The feature is in beta.